Comparative latency is a rating that ranks Claude models against the current lineup. Claude Haiku 5.5 is rated Fastest and Claude Sonnet 5.6 is rated Fast. Three models share the Moderate rating: Claude Opus 5.6, Claude Fable 5.2 and Claude Mythos 5.2. The rating is relative and is not a measured response time. How long a given request actually takes depends on prompt length, output length and thinking effort.